A change approver at a bank is asked to sign off on agent-written changes she has only lightly reviewed. If one breaks production, she expects her name to be on it.

Anthropic's forward deployed engineers describe this tension in "How to prepare for AI-driven code modernization projects." In a regulated environment, individual approvers hesitate because they carry the risk of a bad change, while leadership carries the larger risk of an aging system.

In the authors' experience, the directive for the promotion policy, the tiered path setting how much human review a change gets, is best issued from the top of the organization. Agreeing on it beforehand is also better, so responsibility for a bug that reaches production is shared, not pinned on the approver. They add that this still depends on a certificate detailed enough to serve as real evidence, and on reviewers who understand how Claude arrived at a change.